A ticket-resale marketplace added a background timer to renew its short-lived Claude API token early, fearing that a network blip at renewal time would break its fraud-note summaries. The Anthropic SDK already does this for Workload Identity Federation, the feature that exchanges an identity provider's JWT for a temporary Anthropic access token.

The SDK caches the token. At 120 seconds before expiry it makes an advisory refresh, which is an attempt at a new token exchange. If the token endpoint can't be reached at that moment, the SDK continues to serve the cached token, which remains valid for roughly 90 more seconds.

For a token minted with a 600-second lifetime, the advisory attempt comes 480 seconds in. The tolerance has a limit: at 30 seconds before expiry the refresh becomes mandatory, and a failed exchange then results in an error.